**Q: I heard MCP elicitation forms can't ask for sensitive information, so I assume names and email addresses are banned too. Do I need URL mode just to get someone's username?**

No. In elicitation, the Model Context Protocol (MCP) feature that lets servers ask users for input, the 2026-07-28 specification uses "sensitive information" to mean secrets and credentials that grant access or authorize transactions. Passwords, API keys, access tokens and payment credentials fall in that group and require URL mode, which sends the user to an external URL.

General contact or profile details, such as a name, email address or username, are not categorically prohibited in form mode, where data is collected through the client. Whether to request them that way is at your server's discretion, subject to the user's ability to review the request and decline it.